A script that Kenji wrote generates agent files for his agency's Claude Code plugin from a spreadsheet. One row had its columns swapped, and a whole paragraph landed in the `name` field of `agents/copy-editor.md`. The agent now shows up under its file name, not under anything he typed.

This is how Claude Code treats an overlong name in a plugin agent, which is a Markdown file under `agents/` that defines a subagent Claude can delegate to. When the frontmatter `name` is longer than 256 characters, Claude Code ignores it and names the agent after its file, exactly as it does when `name` is missing. In a plugin named `my-plugin`, the file `agents/copy-editor.md` therefore loads as `my-plugin:copy-editor`.

Kenji fixes the generator so that `name` holds a short label of 256 characters or fewer and the paragraph goes into `description`. He then runs `/reload-plugins`.